**Email to finance: four lines in our Claude API budget draft**

Hi Tomasz,

I read the draft and have notes on four lines.

**Line 3, "Upgrade from Build to Scale."** Please remove it. Anthropic deprecated the Build and Scale plans on October 8, 2024. What replaced them was a standard feature suite (the one previously known as Build), with extra features available by talking to sales.

**Line 5, "Catalog tagging at full price."** This job runs unattended, so it fits the Message Batches API, which handles large batches of messages asynchronously. It was offered at 50 percent of the standard API cost. You asked whether it is experimental. It entered beta on October 8, 2024, and on December 17, 2024, it became available without a beta header, the header a request sends to opt in to a beta feature.

**Line 6, "Caching saves 90 percent."** Two words are missing. Prompt caching reuses prompt content across requests, and when it left the beta header behind on December 17, 2024, the stated reductions were *up to* 90 percent for costs and *up to* 80 percent for latency. The price of a cache read differs by model, so let's budget from our own measurements.

**Line 9, "No way to split spending by team."** Each of our teams has its own API key. On December 4, 2024, the Usage and Cost pages of the Developer Console gained grouping by API key, which gives you that split.

Regards,
Lena